`multiagent_20261001` is a type for the `multiagent` field of an agent in Claude Managed Agents (beta). With this type, dynamic workflows are on unless you disable them. The `multiagent` field itself lets an agent hand work to other agents, either as subagents or in dynamic workflows, and it optionally lets the agent consult an advisor model.